**Q: Claude Code says `one of these is missing, too long, or can't be used`. I thought client IDs were capped at 128 characters. Is that what "too long" means?**

That limit belongs to older versions. Claude Code versions before 2.1.345 accept a client ID of up to 128 characters and scopes of up to 512 characters in total. From 2.1.345, Claude Code accepts a client ID of up to 512 characters and scopes of up to 512 characters each.

Length is only one of the three causes in this in-app sign-in message. After the colon, it names the settings to check. An admin corrects the matching fields on the **Connection** page of the Enterprise Admin Console, and Claude Code refuses each prompt until that is done.